**Questions and answers: when Anthropic can't reach your CMEK key**

*Why does Anthropic need to reach my key at all?*
With customer-managed encryption keys (CMEK), the key stays in your key management service (KMS). Claude has only a record that points to it. An outage of your KMS is one event that can cut Anthropic off from the key.

*Do requests stop right away?*
Not necessarily. For up to 1 hour, requests that store data under the key might still go through. After that hour they fail until Anthropic can reach the key again.

*Does this affect Claude Enterprise users?*
Yes. On Claude Enterprise, the affected requests include messages sent in chat and in voice mode.

*What does a Messages API client see?*
It receives a 503 error whose code is `cmek_key_unreachable`. You can retry these requests.

*Do I have to resend requests in a batch?*
The Message Batches API retries them on your behalf. Its retries end when your key is available or when the batch expires.

*Is an unreachable key handled the same way as a disabled one?*
No. A disabled key produces a 400 error with the code `cmek_key_disabled` on the Messages API. Access to the data returns when you re-enable the key, but requests that failed while it was disabled aren't retried, and retention periods continue to run during that time.